**How does login work for the nCino MCP?**

It uses your own nCino identity. The nCino MCP, the connector in the Claude marketplace that links Claude to an nCino environment, authenticates through OAuth 2.0 with dynamic client registration and PKCE. So there are three pieces to know when someone asks how the connection is authenticated: OAuth 2.0 is the protocol, dynamic client registration and PKCE are used with it, and the identity being authenticated is your nCino identity.